Which chat does a Claude-generated file belong to? In the Claude Compliance API, the metadata for a file the assistant made via tool use answers with a single chat at most. A file used by several chats is reported with just one of those chats, and a file with no recorded chat yields null. The string-or-null field in `GeneratedFileRetrieveResponse` that holds this answer is `claude_chat_id`.